Two contradictory instructions for the same commit can reach Claude in the Claude Agent SDK: your prompt specifies the format `PROJ-142: fix login redirect` and forbids trailers, while Claude Code continues to ask for a `Co-Authored-By` trailer at the end of every commit message. Writing your own rule does not cancel the one Claude Code supplies. The remedy is to turn off the piece of built-in context that your agent's own guidance replaces.